Paying for embeddings only once is the purpose of the checks that the September 2024 Claude Cookbook guide on Contextual Retrieval runs before calling Voyage AI. Data already held in memory is reused as is, and a pickle file saved by an earlier run is read back from this path:

```python
self.db_path = f"./data/{name}/vector_db.pkl"
```

If there is nothing in memory and no such file, all chunks are embedded and written to that location. The Python method that makes these decisions is `load_data(dataset)` on the `VectorDB` class.